The Supersei CRM connector, which lets Claude read and run a Supersei sales CRM workspace, works with any Supersei plan. Trials are included. A user who no longer wants the connection can end it at any time, and there are two places to do so: from Claude, or from Settings > API keys.